**Three things to inspect when a benign coding task is blocked**

The prompt's wording, the programming language and the tool output are the places to look after Claude Fable 5.1 declines harmless coding work. Does the prompt ask whether the code compiles? Is the language a little-known one? Has a tool put base64-encoded data into the context? Each of these makes a mistaken block by the safety classifiers more likely. The response to such a blocked request carries this value:

```text
stop_reason: "refusal"
```